# Questions about who pays for Claude Tag activity

Claude Tag brings Claude into Slack. Depending on the activity, the cost lands on the organization's usage balance, on an individual's Claude seat, or on nobody.

**If I ask Claude for something in a channel, does it use my seat?**
No. Channel work is charged to the organization's usage balance and not to any user's seat. Slack users can work with Claude in channels without holding a seat at all.

**Can an admin see my personal total in claude.ai?**
The spend views in claude.ai are organized per channel, not per user. Attribution to individual Slack users comes from the Analytics API, for organizations on a Claude Enterprise plan.

**What about a one-to-one DM with Claude?**
It depends on whether you have connected a Claude account. If you have, the DM bills to your own seat and leaves the organization's balance untouched. If you haven't, the DM can bill to the organization's usage balance.

**Does it cost anything for Claude to read a busy channel?**
Reading the channels Claude belongs to isn't billed, tagged or untagged. The analytics page at `claude.ai/analytics/claude-tag` calls this Monitoring and shows it as not billed.

**Can a channel spend money when nobody has addressed Claude?**
Yes. A working session that Claude begins on its own initiative does draw on the usage balance, and the analytics page files it under Proactive.

**How do we prevent that in a particular channel?**
Turn off the **Respond automatically** setting for that channel. Claude then stops starting work on its own there.